A language-practice app sends the same conversation summary back on every turn after a long chat has been condensed. The developer worries that each of those turns pays for summarizing again, and is unsure whether the cost logger needs two code paths.

With threshold compaction on the Claude Messages API, neither worry holds. This beta feature (header `compact-2026-01-12`) returns its summary in a `compaction` block once input tokens reach a trigger. Re-applying an earlier block adds no compaction cost, and on those requests the top-level `usage.input_tokens` and `usage.output_tokens` stay accurate.

While the beta is enabled, `usage.iterations`, the per-iteration usage array, is present in every response, including those where nothing was compacted. An entry of type `compaction` shows up only when the request triggered a new compaction. One logger that sums across `usage.iterations` therefore covers every turn.